**I put `marketplace.json` on my web server with the plugin folders right next to it. Won't Claude Code just grab them from there?**

It won't. A marketplace is the catalog Claude Code installs plugins from, and when someone adds one by a URL such as `https://example.com/marketplace.json`, only that JSON file is downloaded. Claude Code doesn't go back to the server to fetch plugin files by relative path. An entry with a `source` like `./plugins/my-plugin` therefore refers to a directory that was never fetched.

You can fix it in either of two ways: give every entry a source Claude Code can fetch independently, such as a GitHub repository, or host the marketplace in a git repository and have users add it by the repository URL, which clones everything.